**Personal key versus service account key in an integration**

A personal key and a service account key give an integration on Claude Platform different lifetimes. The personal key depends on its user: remove that user from the organization and the integration can no longer authenticate. The service account key acts as a service account, a non-human identity, so the integration keeps running after the person who created the key is removed. One condition applies to that continuity: the service account must not be archived, because archiving it stops its keys.